Trimming Claude's reply down to its tool calls, or spreading the results over several messages, departs from the manual tool loop pattern of the Anthropic Java SDK. Every pass adds exactly two messages to the beta request builder. One is the complete response as received, thinking blocks included, and `addMessage` appends it. The other follows it: a single user message pairing each `tool_use` block (a call) with one `tool_result` block (its answer), appended by `addUserMessageOfContentBlockParams`.

```java
createParamsBuilder
    // Claude's BetaMessage, unchanged
    .addMessage(response)
    // One tool_result per tool_use block
    .addUserMessageOfContentBlockParams(toolResults);
```